A connection lost partway through a streamed Claude API response shows up in one of two forms in the TypeScript SDK, depending on how the stream was started. Setting `stream: true` on the request means catching an error that belongs to the runtime, `TypeError` being one example. Starting it through `client.messages.stream()` means the class to catch is `AnthropicError`.